**The least configuration for a script-fixing helper**

A bookkeeper who codes on the side wants a helper that repairs her ledger-import scripts. It has no reason to browse the internet, and she wants as little setup as possible. A minimal Claude Managed Agents agent in Python covers this:

```python
agent = client.beta.agents.create(
    name="Coding Assistant",
    model="claude-opus-5-6",
    tools=[
        {
            "type": "agent_toolset_20260401",
            "default_config": {"enabled": True, "permission_policy": {"type": "auto"}},
            "configs": [
                {"name": "web_fetch", "enabled": False},
                {"name": "web_search", "enabled": False},
            ],
        },
    ],
)
```

`agent_toolset_20260401` is the built-in toolset. Its `default_config` turns the tools on and applies the `auto` permission policy, while `configs` switches off both web tools by name. Under `auto`, a tool call can pause for approval, so her event-stream loop has to answer paused calls: `deny` when nobody is watching, and never a blanket `allow`. She creates this agent once and stores `agent.id`.